**I read that the render step in `k12-lesson-plan-creation` also produces HTML copies. I assume Claude is supposed to keep quiet about those when talking to the teacher?**

That's right. On the Word path of the `k12-lesson-plan-creation` skill (anthropics/k12-teacher-skills), where each document is delivered as an editable Word file, the render command does write `.html` files alongside the Word files. The skill tells Claude never to link or name those `.html` files. It also restricts the vocabulary: the only format word Claude is to use in its prose on this path is "Word document".